After a planning retreat, a school administrator named Ruth has forty action items in her notes, a batch of old tasks to revise and several that no longer apply. Entering and fixing them one at a time in Astravue would take her afternoon.

The Astravue App for Claude offers bulk tools, which act on several items together:

```
astravue_bulk_create_tasks
astravue_bulk_update_tasks
astravue_bulk_delete_tasks
astravue_bulk_create_tags
```

Ruth's new action items fit `astravue_bulk_create_tasks`, the revisions fit `astravue_bulk_update_tasks`, and the obsolete tasks fit `astravue_bulk_delete_tasks`. If she wants a set of new labels for sorting the work, `astravue_bulk_create_tags` creates tags in bulk. The app's listing says write actions are explicit and scoped to the work items the user names, so Ruth names the tasks she wants changed or deleted.